Out of habit from other command-line tools, a platform engineer puts the option first and the name of his payroll system second, and the assessment treats the option as the thing to examine. This follows from how the `modernize-assess` command in the code-modernization plugin for Claude Code chooses its mode. If the arguments start with `--portfolio`, it runs Portfolio mode on the directory that follows. In every other case it runs Single-system mode on the first token, so a flag in first place is read as the system name.

Flags therefore go after the system name, in the form `<system> --show-secrets`:

```
/code-modernization:modernize-assess payroll --show-secrets
```

`--portfolio` is the one argument that belongs at the start, because that position is what selects Portfolio mode:

```
/code-modernization:modernize-assess --portfolio <parent-dir>
```